**Q: I usually check which tools an integration exposes before I add it to Claude. What does the lastminute.com plugin list?**

The Tools section of the lastminute.com listing in the Claude marketplace names a single tool, `search_flights`. No parameters or further description of it appear there. The listing's description is broader than that one name: it says users can search, compare and book flights, hotels and dynamic packages (a flight plus a hotel) across a global network of airlines and hotel suppliers. It doesn't name separate tools for hotel search, package search or booking, so `search_flights` is the only tool identifier you will find on the page at claude.com/marketplace/plugins/lastminute-com.